**CRM-based sales reporting in Claude.ai**

Claude.ai can turn data from a customer relationship management (CRM) system into a complete sales report. Once the CRM, such as HubSpot, is connected, Claude pulls live metrics from it, analyzes the trends in those numbers, and combines them with the business context the user supplies. The full report is ready in minutes, and the user does no manual data formatting along the way.